**`dictation stopped` in the Claude Code footer**

`dictation stopped` begins the part of a Claude Code footer message that explains why a voice recording ended by itself. It appears in tap mode, where one tap starts recording and a second tap normally sends the prompt. When the recording ends without that second tap, the dictated words remain in the prompt and are not sent. Press `Enter` to send them.